Both the orchestrator-worker pattern and the executor-advisor pattern belong to one family on Claude Platform, the multimodel strategies. Their mechanics differ, since an orchestrator delegates bulk work to lower-cost workers and an executor escalates hard decisions to an advisor. Their goal is identical. Each one pairs a lower-cost model with a frontier model, and each is arranged so that most of the application's tokens are billed at the lower rate.